Every reporting cycle, Leila downloads files from one system, renames them, and hands them to Claude Cowork by hand. As the marketing operations lead at a software company, she would prefer that Cowork reach those systems itself, provided she still decides what it can touch.

Connectors are the feature for this. A connector lets Claude Cowork work directly with a user's systems, and Cowork is more powerful when it can do so. The user controls permissions and access.

To set one up, Leila opens Customize → Connectors in Cowork and connects the tools she needs. For an ad performance recap, the suggested ones are HubSpot for campaign performance and attribution, Google Drive, and optionally BigQuery for querying ad-platform and GA4 data from a warehouse.